The language Claude listens to and speaks aloud is not decided by the display language picked for the interface. A user who has switched the menus to French and also wants spoken conversations in a particular language needs to look at a second control. That control is the dedicated language setting for Claude's voice mode.